**Choosing a credential mode for an MCP tunnel stack**

MCP tunnels on Claude Platform (research preview) connect Anthropic to MCP servers in your private network through two containers that you run, a proxy and the cloudflared connector. At runtime this stack needs two credentials. The *tunnel token* authenticates cloudflared's outbound connection. The *server certificate*, signed by a certificate authority (CA) registered on the tunnel, is what the proxy presents in inner TLS, the handshake between Anthropic's back end and the proxy. You can supply the pair in one of two ways.

**Programmatic access fits when you want no long-lived secret copied by hand.** A setup component does the provisioning. It authenticates to the Tunnels API through Workload Identity Federation, fetches the tunnel token, generates a CA and server certificate locally, and registers the CA with Anthropic. The prerequisite is a federation rule with the `workspace:manage_tunnels` scope. This mode is also known as the programmatic flow.

**Manual provisioning fits when that federation rule isn't in place, or when you want to perform the steps yourself.** You copy the tunnel token from the Claude Console and generate the CA and server certificate on your own, with `openssl` for example. You then register the CA in the Console and give the token and certificate to the stack as secrets. No setup component runs in this mode, which is also called the manual flow.

The Helm chart uses different labels for the same choice:

| Approach | Helm name | Value |
| --- | --- | --- |
| Programmatic access | Managed mode | `setup.enabled: true` (default) |
| Manual | External mode | `setup.enabled: false` |

Because `true` is the default, a Helm deployment runs in Managed mode unless you switch it.